Tunde, a student at a weekend coding meetup, ran the guided demo in Anthropic's `anthropics/agent-sdk-workshop` repository with nothing turned on. The agent replied to the company briefing task without looking anything up, and he assumed his setup was faulty.

What he saw is Stage 0 of the Agent SDK workshop's guided demo. At this stage all three switches in `config.py` (`ENABLE_TOOLS`, `ENABLE_SUBAGENTS` and `ENABLE_MEMORY`) are off, and the agent is just chat with a system prompt. It is the baseline for the three stages that follow. Tunde should read this first output closely, since it gives him something to compare against. His next step is to turn on `ENABLE_TOOLS` in `config.py` and run `./workshop demo` again from the repository root.